**Silence approves, an error refuses**

Approval of a URL in the beta browser toolset needs no return value, and refusal is an exception whose text goes to Claude. Ahead of each `navigate` to a URL, Anthropic's TypeScript and Python SDKs hand your function the call's context (`BetaURLContext`) and Claude's unmodified URL. If the function throws `ToolError` (raises it in Python), the driver's `navigate` is never reached. This function is the URL policy. The TypeScript version here relies on `isAllowed`, a test that you write.

```typescript
function urlPolicy(ctx: BetaURLContext, url: string): void {
  if (!isAllowed(url)) {
    throw new ToolError(`blocked: ${url} is not on an allowed host`);
  }
}
```